`.version-manifest.json` can list several packages. Where it does and PRs add changelog entries, the anthropic-sdk-typescript `CLAUDE.md` says each package has its own `CHANGELOG.md` and its own `.changelog/` directory of entry files, and a PR adds an entry to every package it changes. A release leaves out a package whose `.changelog/` holds no file. As a result, a change merged with the `skip-changelog` label ships only once another change has added an entry for that package.